The maintainer of a Claude-powered chess coaching app keeps adding grading checks to his eval, and he has been copying every new check's name into a config file by hand. Last week he forgot one.

The built-in adapter for Claude API hillclimb evals can spare him that list. When `.claude/hillclimb/<flow>/_state.json` omits `metrics`, `adapter.load()` infers them from the union of the `grade` keys. If some results are graded on `legal_move` and others on `legal_move` and `tone`, both names become metrics.

The `metrics` array is still required in the adapter's output, `state.json` (hillclimb state schema v2); only the on-disk declaration is optional. Declaring it remains useful when he wants control over a metric's `label`, `kind`, `scale` or `better` setting, since the built-in adapter passes `metrics` through from `_state.json` when it is present.